**Using "No seat assigned" to swap Premium and Standard seats**

"No seat assigned" is an option in the Tier dropdown that frees a member's seat while keeping them in the organization. On a legacy seat-based Claude Enterprise plan with all Premium seats assigned, it allows a swap without purchasing an additional seat. To move User A from Premium to Standard and User B from Standard to Premium:

1. Go to Organization settings > Members.
2. Change User A to "No seat assigned," which frees one Premium seat.
3. Change User B to "Premium."
4. Change User A to "Standard."